Keeping an MCP server's tool list fixed across a multi-turn Claude conversation depends on returning assistant messages exactly as received. Those messages include `mcp_tool_listing` blocks, which must stay in the history, and a parser that takes `content[0]` needs to step past them. The other requirement is the beta flag: on the Claude API and Claude Models on Google Cloud (Anthropic managed), every MCP connector request sends `mcp-client-2026-09-15` in place of `mcp-client-2025-11-20`.